A shell script on a Compute Engine instance feeds an astronomy club's observation logs to the Claude API for summaries. Its maintainer has been assembling the long metadata-server URL by hand to get a Google-signed token, and keeps mistyping the query string.

The gcloud CLI offers a shorter route. For Workload Identity Federation (WIF), in which a Google identity token is exchanged for a short-lived Claude API access token, this command prints the token:

```bash
gcloud auth print-identity-token \
  --audiences="https://api.anthropic.com" \
  --include-email
```

The `--audiences` value is the audience registered on the Anthropic side, `https://api.anthropic.com`. The `--include-email` flag matters because the federation rule at Anthropic should match on the token's `email` claim as well as on `sub`. With the token in hand, the script exchanges it at `POST /v1/oauth/token` and calls the Claude API.